Matching a library's name to a Context7-compatible identifier is the job of the `resolve-library-id` tool, while fetching documentation for a given library is handled by `query-docs`. These are the two main tools of Upstash's documentation lookup plugin in the Claude marketplace, which is named Context7.